Your Anthropic representative is the contact for a 503 from the Compliance API local session endpoints that recurs across runs, whether it concerns the index, captured content, retention overrides or session tags. Include the `request-id` response header in the report. One exception applies: when a customer-managed encryption key is behind the captured content error, get in touch only if the error continues while that key is usable. For service-wide incidents, check status.anthropic.com.